To give developers a memorable name, a gateway operator at a media company created the alias `prod-opus` in the organization's LLM gateway and told everyone to select it in Claude Code. Requests succeed, so he assumes Claude Code knows what the model behind the name can do.

When the installed Claude Code version doesn't recognize a model ID, it uses default assumptions for three things: adaptive reasoning, the effort parameter, and the context window. An alias such as `prod-opus` stays on those assumptions until a later Claude Code version recognizes the ID or the administrator maps it. No error flags this, and the assumptions can change when developers upgrade. He can remove the uncertainty by routing Anthropic model IDs at the gateway, or by adding a `modelOverrides` entry that maps the Anthropic model ID to his alias.